Spring.new's platform automates application development with Claude's agentic capabilities, and Anthropic's customer story names five uses. In Context Analysis, Claude examines prompts and gathers context from integrated sources like Google Sheets. Architecture Planning produces detailed blueprints with component flowcharts and data flows. Multi-Integration Development connects with 200+ business tools. During Iterative Enhancement, users refine applications in natural language while Claude maintains functionality. In Error Resolution, Claude identifies and fixes application errors automatically.